**Getting a new connection into scheduled work in Slack**

Suppose your admin added a connection for a service, and the work Claude runs on a schedule in Slack still lacks it. Go to the schedule itself and either edit it or create it again. The admin here is whoever manages your organization's Claude account at claude.ai, who is often not your Slack administrator. Editing or recreating is the remedy for a Claude Tag scheduled job without its connection.